An administrator who wants Claude Desktop to stop sending crash reports and product analytics to Anthropic has to make a change, because the app sends both by default. The shutoff can be complete. It is set through managed configuration, or, when the organization's third-party (3P) mode deployment is managed from the Enterprise Admin Console (Organization settings on claude.ai), from that console. The data stopped in either case is what Anthropic calls operational telemetry.